**`self_sleep` and `wake_level` in `updated_fields`**

`self_sleep` and `wake_level` are the Activity Feed's names for a single Claude Tag setting, `reply_mode`. Both are listed in the `updated_fields` of `ccr_agent_updated`, the event for a setting change on a Slack channel or workspace, every time `reply_mode` changes. The pair therefore represents one changed setting. The Claude Tag API is in beta and is available only to Claude Enterprise organizations.